Millions of people within two months of launch is the adoption figure that Anthropic's Problem Solvers page reports for a platform on which software is built through conversation. Anyone can use it, and no engineering team is required. The platform is Lovable, and the founder who represents it on that page is co-founder and CEO Anton Osika.